While an autonomous agent works on a task, it and the application exchange messages. Some of these carry a user's turn, some carry the result of a tool, and others report status. Claude Managed Agents, a beta feature of Claude Platform, groups all such messages between application and agent under a single term: events.